Students in all three tiers of a differentiated English language arts lesson work toward the same goal, because the objective is preserved from the original lesson rather than rewritten per group. Teachers who name no particular learner needs still get supports: the plan's header records that Universal Design for Learning (UDL) defaults were applied, meaning sentence supports and vocabulary support for every tier. Both rules belong to the ELA teacher plan template of `k12-lesson-differentiation`, a skill in the anthropics/k12-teacher-skills repository.